To let Claude operate desktop apps on your screen in Cowork or Claude Code, open Claude Desktop's settings and check Capabilities first. If no Computer use section appears on that page, the control is under System instead, within This computer. In either place the switch you turn on is labeled Enable computer use. The feature is in beta on macOS and Windows and limited to Pro, Max, and Ultra plans.